**Q: My Zoom Cobrowse integration just returned error 2001. I'm guessing that points to my token and not to the session itself. Am I reading it right?**

Yes, 2001 is a token error. According to the zoom-cobrowse-sdk skill in the Zoom plugin (GitHub repository anthropics/knowledge-work-plugins), Zoom Cobrowse SDK error codes fall into three groups:

- 1001-1017: session errors
- 2001: token errors
- 9999: service errors

A code from 1001 through 1017 therefore concerns the co-browsing session, and 9999 concerns the service. For token structure and signing, the skill has a JWT Authentication guide. It notes that a common mistake is putting the API Key instead of the SDK Key in the JWT `app_key` claim. The skill's complete error code reference is `references/error-codes.md`.